A Skill can be trustworthy on the day it is reviewed and compromised later without any edit to its own files. This can happen when something it depends on outside the package changes over time. Consider a Skill for Claude that pulls reference text from a web address: that text might carry malicious instructions. For this reason, among Agent Skills (Claude's packaged instructions, scripts and resources), those that fetch data from external URLs pose particular risk, whoever wrote them.